**Covered Models at a glance**

Covered Models number seven, drawn from three model families:

- Claude Opus: version 5.6
- Claude Fable: versions 5.2, 5.1 and 5
- Claude Mythos: versions 5.2, 5.1 and 5

Anthropic's designation attaches a 30-day data retention requirement to each of them, on every platform that offers the model. The exception is an organization that qualifies to use the model with zero data retention.